**New disks, slow pushes and stop time for self-hosted runners**

Give every session its own new disk, and allow a runner 110 seconds or more to stop. These two rules for Claude Code self-hosted runners appeared on December 10, 2026, with version 2.1.345. The disk rule exists because resumed sessions on a kept disk may carry old file copies that undo a teammate's work at commit time. Operators were also told that a slow push could keep its session held for as long as 15 minutes. All of this concerned runners using `--push-outcome-on-release`.